**Q: My hosting platform can't mount files. It only injects the OIDC token as an env var. Is Claude API federation off the table for me?**

Not at all. The Anthropic SDK accepts the JWT for Workload Identity Federation (WIF) in two forms, and one of them is meant for platforms like yours. Put the literal token string in `ANTHROPIC_IDENTITY_TOKEN`:

```bash
export ANTHROPIC_IDENTITY_TOKEN="eyJhbGciOiJSUzI1NiIs..."
```

The other form is `ANTHROPIC_IDENTITY_TOKEN_FILE`, which holds a filesystem path such as `/var/run/secrets/anthropic.com/token`. The SDK reads that file again for every exchange, so a projected token that rotates on disk is always current when it is sent. Either variable satisfies the identity token requirement, alongside `ANTHROPIC_FEDERATION_RULE_ID` and `ANTHROPIC_ORGANIZATION_ID`.